**A batch job rejected for its output limit**

Batch requests tuned for very long responses on Claude Opus 5.5 may set `max_tokens` above the standard limit; Java and PHP spell it `maxTokens`, C# and Go `MaxTokens`. Sent to Claude Opus 5.6, such a request returns an error, and the fix is to bring the value back within the standard limit. The larger allowance depended on a beta header that has no effect on Claude Opus 5.6, `output-300k-2026-03-24`.